When a single direct query is too narrow, a Claude user exploring Global Burden of Disease data can get a narrative overview with tables, charts and maps. Five ready-made profiles produce such overviews: Location, Location Comparison, Disease, Sub-cause Comparison and Risk-Outcome. They belong to IHME GBD, the Claude marketplace connector for the Institute for Health Metrics and Evaluation's study, and they sit alongside its direct queries.